`templates/viewer.html`, the starting template of the algorithmic-art skill in Anthropic's anthropics/skills repository, is divided into parts that Claude keeps and parts that Claude replaces. The layout structure, sidebar organization, Anthropic colors and fonts, seed controls and action buttons stay unchanged. Three things get replaced for each artwork: the p5.js algorithm, the parameter definitions, and the UI controls in the sidebar's Parameters section.